**My manager wants a short rundown of what we could automate for Claude in Slack. What does the API cover?**

The Claude Tag API, in beta and limited to Claude Enterprise organizations, handles three main jobs:

1. **Changing settings:** it adjusts how Claude behaves in a Slack channel or a whole workspace, for example by storing instructions.
2. **Auditing:** it shows which settings apply and which level each one comes from.
3. **Granting tool access:** it gives Claude access to your tools through Claude Tag Bundles. A Bundle is a named set of access that you attach to a channel or workspace.

Some tasks stay in claude.ai, such as connecting a Slack workspace. Your Enterprise Admin API key needs `read:claude_tag`, plus `write:claude_tag` to make changes.